A technical writer's app lets Claude revise files in a documentation folder. Before launch, the developer sets aside time to hunt for caching quirks tied to file editing, having learned that switching web search on or off invalidates caches.

There are none to find. The text editor tool on the Claude API is a standard client tool with no special prompt caching interaction, so the general rules for tool definitions are enough. To cache the definitions, the developer adds this field to the last tool in the `tools` array:

```json
"cache_control": { "type": "ephemeral" }
```

That marker caches the tool-definitions prefix from the first tool through the marked one. The general invalidation rules apply as well: modifying tool definitions invalidates the tools, system and messages caches, and changing `tool_choice` invalidates the messages cache.